The backend of a podcast hosting service is already in production, and its maintainer now wants to add a Claude-based feature to it. She has no use for an entire new application, and she has no time for a series of lessons. Her habit so far has been to guess at an implementation, run it, and patch whatever breaks. Working code that she could reproduce and adapt would be faster.

The Claude Cookbook is the match. It provides replicable code samples and implementations, meaning code that a developer can reproduce in her own project. It is found at:

https://platform.claude.com/cookbook

She browses the Cookbook for a sample near her task, replicates it, and then adjusts it to fit the podcast service. Quickstarts, by comparison, are deployable applications, which is more than her existing backend calls for.